**Decision guide: remember the last model, or reset every conversation?**

A Claude Enterprise organization with a default model has two ways for members' new conversations to begin.

**Leave the standard behavior** if members should carry their own choice forward. Claude remembers the model each person last selected and starts the next conversation there. With a default of Claude Sonnet 4.6, someone who moves to Claude Opus 4.7 keeps starting on Opus 4.7 until an admin updates the default.

**Turn on "Always start with the default model and effort level"** if each new conversation should return to the default model at the default effort level. The same member's next chat then opens on Sonnet 4.6, whichever model was used last. In Organization settings > Models, under Default model, select "Choose a specific model," pick the model, turn on the switch, and click "Save." The switch isn't available with Anthropic's recommended default.

Weigh these points before choosing the switch:

- It doesn't restrict choice. Members can change model and effort inside a conversation, and only the next conversation resets.
- New conversations follow the default when it changes, including a move to a newer version of the chosen model.
- It covers chat, Cowork, Claude Code, Claude for Office, Claude Design, and Claude Science.
- Members who have Auto through the model router (beta) are an exception. On web and desktop, their new chats in the unified Claude experience start on Auto, even after a model switch in the previous chat.
- Projects keep their own selection for each user. New projects and new Cowork tasks in a project start on the default model, but an existing chat project opens on the model that user last picked there.